A student in a university investment club has a finished model and valuation but never wrote up the company's background, and asks Claude for the report's charts anyway. Task 4 (Chart Generation) of the initiating-coverage skill in Anthropic's financial-services repository draws on four inputs: the Task 1 company research document for 9 charts, the Task 2 financial model with all 6 tabs for 8 charts, the Task 3 valuation tabs added to that model for 6 charts, and external data access for 2 charts. If any of Tasks 1, 2 or 3 is incomplete, the skill tells Claude to stop immediately and say which tasks must be completed first. Claude is not to create placeholder charts or skip charts because data is missing, so the student needs to run Task 1 first.